**Is the advisor tool beta in Go?**

*Quick check before I plan this: can the advisor tool go on the same client call as my other Anthropic tools?*

It is beta, and that determines the call. The Anthropic Go SDK names the advisor tool `BetaAdvisorTool20260301Param` and places it in the beta namespace, so a request that uses it goes to `client.Beta.Messages.New`. If your code currently sends requests through the non-beta `client.Messages.New`, the ones that include the advisor tool have to move to the beta method.

When searching the SDK, remember the `Beta` prefix. It sets this struct apart from Anthropic-defined tool structs such as `WebSearchTool20260318Param` and `MemoryTool20250818Param`, whose names have no such prefix.